**The owner's organization isn't offered once an app is live**

A developer publishes an app, signs in with an account that belongs only to the organization owning it, and finds nothing to approve. The approval page is equally empty for someone who holds neither Admin nor Billing in any Claude organization, and for someone whose organizations are all of a kind that can't link. Going back to the app from that page, in the Claude Platform OAuth linked billing beta, delivers `access_denied`.